**Design note: safeguards for an IP allowlist sync job in the Claude Console**

This job keeps a Claude Console organization's IP allowlist, its permitted address ranges, in step with a network inventory through the Admin API's beta IP allowlist endpoints.

**Prerequisites.** The list belongs to an organization, so a developer with an individual Console account sets one up before starting. The job writes with an access token, which replacing the list requires. A read-only preview could use an `org:admin` access token, a Console Admin API key, or a personal or service account key that has no workspace scope and is linked to an account with the admin role.

**Out of scope: enabling the allowlist.** The job edits the very list shown on the Console settings page, but the API offers no way to switch enforcement on or off. That step stays with someone such as an admin or owner.

**Preflight.** A read returns `enforcement.type`, which is `enabled` or `disabled`. When enabled, `enforcement` also includes `admin_access`, for example `{ "type": "any_address" }`. An operator reviews it ahead of the first write to confirm a way back in.

**Removal review.** Each write substitutes a complete list, and omitted ranges disappear. The API guards only the address sending the request, and it does that only with the allowlist on. The job therefore compares old and new lists and holds removals for approval. One more reason to pause is that a removed range over the allowlist limits can't be restored.

**Result handling.** No partial-save logic is needed, as a request stores all its changes or none. The response sorts ranges as text, so the job compares them as sets, and it logs the new `ip_ranges_version`.